**Support ticket: "My test didn't trigger an Access Transparency event"**

**Opened by Marek:** Anthropic enabled Access Transparency for our organization yesterday. To test it, I sent some Messages API requests, changed an admin setting and read the Compliance API Activity Feed. Nothing new is labeled `anthropic_access`. Do I need a different key or URL?

**Reply from Dana:** Your key and URL are fine. Access Transparency has no endpoint or credentials of its own. Its events show up in the same Activity Feed, under the Compliance Access Key you already use, so our export job and SIEM integration still apply. Since you can read the feed, the Compliance API is clearly on. If it were off, you would have to turn it on and create a key first.

The test couldn't have produced that activity, though. An `anthropic_access` activity is written when an Anthropic employee views our retained covered content, one for each view. Everything you did was our own organization's activity. API calls, admin actions and Compliance API reads fall under the standard Activity Feed event types.

**Marek:** Anthropic's systems handled my prompts. Shouldn't that count?

**Dana:** No. Model serving, safety classifiers and abuse-detection pipelines process content as part of normal operation, and none of them generates `anthropic_access`. An empty result says nothing about whether machines processed the request. Automated processing can initiate exactly one Access Transparency event, `cmek_preserve`, which records that content was preserved. CMEK stands for customer-managed encryption key.

**Status:** closed, working as designed.